`--audience api://AzureADTokenExchange` belongs on the federated credential of a user-assigned managed identity in an Azure Kubernetes Service (AKS) setup for Claude API Workload Identity Federation. Microsoft Entra fixes this value as the audience of Kubernetes service account tokens coming in. It has no relation to the Claude API audience, which is an app registration that you create in your tenant. That registration's client ID shows up as `aud` in the v2.0 token Entra issues, and this is the audience Anthropic checks.